Staging and production for a pet-boarding scheduler share one container image, and the developer would like a single start command with the differences supplied from outside. The orchestrator also stops containers on each release, sometimes while the Claude agent is mid-task.

`ant beta:worker poll`, the CLI worker for self-hosted Claude Managed Agents, suits both needs. Its flags fall back to environment variables, so each deployment sets its own environment ID and key:

```sh
export ANTHROPIC_ENVIRONMENT_ID=env_...
export ANTHROPIC_ENVIRONMENT_KEY=sk-ant-oat01-...
ant beta:worker poll --workdir /workspace
```

When `--environment-key` is passed explicitly, it overrides `ANTHROPIC_ENVIRONMENT_KEY`. A leftover flag in the start command would therefore win over the deployment's variable.

Stopping needs no wrapper script. On SIGTERM or SIGINT, the command drains its in-flight work and then exits cleanly.